Reviewing a dispute timeline, the head of litigation at a regional bank notices two dates are absent: the day her team issued a hold, and the day they drafted their memo recommending a reserve. She asks whether something was dropped.

Nothing was dropped. The /chronology skill in Anthropic's litigation-legal plugin (GitHub repository anthropics/claude-for-legal) uses these very items as examples of what belongs in `history.md`, counsel's running log in the in-house `--matter` mode, rather than in `chronology.md`, the advocacy-facing timeline of facts. Issuing a hold is an internal action, so it goes in `history.md` and usually not in the chronology, because it is not a fact of the dispute. The drafting of a reserve recommendation memo goes in `history.md` only. She will find both dates in the log.